**Q: What permissions does an app need to create, view, edit and remove shared line groups in Zoom Phone?**

The Zoom plugin for Claude answers this in its granular OAuth scopes reference in the anthropics/knowledge-work-plugins repository. Five base scopes apply, each completed with `:admin` or `:master`:

- Create a group: `phone:write:shared_line_group`
- Get a group: `phone:read:shared_line_group`
- Update a group: `phone:update:shared_line_group`
- Delete a group: `phone:delete:shared_line_group`
- List groups: `phone:read:list_shared_line_groups`

The first four share the resource `shared_line_group` and change only the action. Listing, which the reference calls "The list of shared line groups", uses the plural resource, giving full scopes such as `phone:read:list_shared_line_groups:admin`.